**Tool results on `self_hosted` environments in Managed Agents**

On a `self_hosted` environment, tools routed to the sandbox are run by the client instead of the server, so the outcome of an agent-toolset tool execution comes from the client. The beta List Events response for Amazon Bedrock (`GET /anthropic/v1/sessions/{session_id}/events`) includes an object described for this purpose and restricted to `self_hosted` environments: `BetaManagedAgentsUserToolResultEvent`. One caution applies on Amazon Bedrock: the Bedrock `agent.tool_result` object states that neither that event nor `user.tool_result` can be sent by clients.